**Can all our Managed Agents share one Keycloak user?**

*Subagents feel like part of their parent, so I planned one user per agent family, with roles managed through a group.*

Neither part of that plan fits. Keycloak doesn't check `agent_id` in the workload authorization grants that a self-hosted Claude Managed Agents deployment signs, so each agent and each subagent has its own Keycloak user in place of that check.

Add every such user with no group. On the user's **Role mapping** tab, assign only the roles that correspond to that agent's scopes. You will also see a role beginning with `default-roles-` that Keycloak adds on its own, and it can stay. Get each existing agent's ID and scopes from the deployment's operator.